**Side by side: the Vertex AI and Microsoft Foundry clients in the Anthropic PHP SDK**

Of the three cloud clients in Anthropic's PHP SDK, two look alike at first glance. Both classes are named `Client` inside their own namespace, and both have a private constructor. Writing `new` in front of either one is not possible; the static method `fromEnvironment()` builds them. This sets them apart from `Anthropic\Client` and from `MantleClient` for Amazon Bedrock, which are instantiated with `new`.

The resemblance ends at the arguments. Claude on Google Vertex AI is addressed by a region and a project, passed as the named arguments `region:` and `projectId:`:

```php
use Anthropic\Vertex;

$client = Vertex\Client::fromEnvironment(
    region: 'global',
    projectId: 'my-project-id',
);
```

Claude on Microsoft Foundry is addressed by `baseUrl` or `resource`, and one of the two is required:

```php
use Anthropic\Foundry;

$client = Foundry\Client::fromEnvironment(
    baseUrl: 'https://<resource>.services.ai.azure.com/anthropic/v1',
);
```

| | Google Vertex AI | Microsoft Foundry |
|---|---|---|
| Import | `use Anthropic\Vertex;` | `use Anthropic\Foundry;` |
| Built with | `Vertex\Client::fromEnvironment()` | `Foundry\Client::fromEnvironment()` |
| Arguments | `region:`, `projectId:` | `baseUrl` or `resource` |
| Prepare first | `composer require google/auth` | set `ANTHROPIC_FOUNDRY_API_KEY` |

The last row is the one to check on a new machine. The Vertex client depends on an additional Composer package, `google/auth`, while the Foundry client expects its API key in that environment variable. Vertex shares its kind of requirement with Bedrock: `MantleClient` needs `aws/aws-sdk-php` installed in order to read AWS credentials from the environment.